`workflow_run.status_running` can appear more than once for the same dynamic workflow run in Claude Managed Agents (beta). Besides marking the start of execution, it is sent again every time the run resumes after pausing at the session budget, the spending cap set when the session is created. Interrupts are handled differently: a run that resumes following an interrupt might not send the event.